Creating the buckets for an Enterprise Frontier Safeguards (EFS, beta) platform on Google Cloud depends on files that arrive only after approval: the Anthropic account team sends an approved platform a Terraform module. To extract it, make a folder named `module` and unpack the archive there:

```bash
mkdir module && tar -xf download.tar -C module
```

Instructions for checking the extracted files ship inside the module, at `module/cms-setup/README.md`, and the platform follows them after unpacking.